Hoping to trim the bill, the maker of a crossword-clue generator plans to hide Claude's reasoning and set a tight length limit, since each clue is only a few words long. She hasn't checked what the Claude API shows when she sets nothing.

Thinking configuration has two parts that she needs to know. First, the display of thinking has defaults, so she should set `display` deliberately if the default isn't what her interface needs. The choice is about visibility only: the bill is the same for every `display` value.

Second, limits apply to a request that uses thinking, and she should check them before shipping. Her length limit is affected too, because `max_tokens` is a hard limit on thinking and text together, and too low a value cuts off the answer. To spend less, she can compare lower effort levels, which can cost quality on hard tasks.